Before writing any application code, a security analyst named Ravi wants a quick terminal check that his Compliance API key can retrieve one version of a Code Artifact. He has the key, the Artifact ID and a version identifier in environment variables.

A single curl call to the Compliance API's Download Code Artifact Version Content endpoint does the job. The key travels as a Bearer token in the `Authorization` header, and the `anthropic-version` header is set to `2026-10-21`:

```bash
curl https://api.anthropic.com/v1/compliance/apps/code/artifacts/$ARTIFACT_ID/versions/$VERSION_ID \
    -H 'anthropic-version: 2026-10-21' \
    -H "Authorization: Bearer $ANTHROPIC_COMPLIANCE_API_KEY"
```

`$ARTIFACT_ID` holds a tagged ID such as `cart_abc123`, and `$VERSION_ID` holds an opaque identifier from the Artifact's `versions` list. The content streams back as the response body, in chunks with no `Content-Length`. A `503` means the content can't be served right now, and Ravi should retry with backoff.